`Google Cloud credentials expired or invalid` is an error that Claude Code can display when it uses Claude Models on Google Cloud (Anthropic managed), the Claude API that Anthropic runs through your Google Cloud project. If the message tells you to refresh your Google Cloud credentials, create Application Default Credentials again. For a Google account, run:

```bash
gcloud auth application-default login
```

For a service account key file, use a new key, and set `GOOGLE_APPLICATION_CREDENTIALS` to its path.